A travel-booking company runs Argo CD 3.1 and normally writes a chart version into each Application. Its engineer has verified one specific copy of a chart and wants certainty that this copy is what gets synced.

For the Claude Enterprise MCP tunnel chart on Argo CD 3.1 or later, the answer is an `oci://` source with the chart digest in `targetRevision`:

```yaml
source:
  repoURL: oci://us-docker.pkg.dev/anthropic-public-registry/charts/tunnel
  path: .
  targetRevision: <chart-digest>
```

The usual habit works against him here. With a version in `targetRevision`, Argo CD deploys whichever chart the registry serves, so nothing ties the sync to the copy he verified. He keeps the digest in that field. Argo CD releases before 3.1 need a different kind of source, one with a `chart` field.